Start by asking which Claude product the organization uses, since that answer settles both the usage and cost APIs it can call and the key it must send. On Claude Enterprise (claude.ai), the key is an Analytics API key. On Claude Console (Claude Platform), it is an Admin API key or some other Admin API credential. Of the three APIs that report usage and cost, only one accepts callers from either side: the Usage and Cost Analytics API, which is in beta.